`--client-label <label>` sets the label that a Claude Code self-hosted runner sends when it registers. Without the flag, the label is the host's hostname. The same value shows up in metrics, as the `client_label` label of `claude_code_self_hosted_runner_info`. You can also set it through the variable `SELF_HOSTED_RUNNER_CLIENT_LABEL`. The option requires Claude Code v2.1.248 or later, and it applies to self-hosted environments, which are in public beta on Team and Enterprise plans.

```bash
claude self-hosted-runner --environment-secret-file <path> --client-label <label>
```